`underwriting-mcp.radix.com` is the address that Claude is connected to when it uses Radix's underwriting MCP (Model Context Protocol) server through the marketplace plugin. The connection to that host comes packaged with the skills written for the server. Both the component that makes the connection and the Claude plugin that contains it are called Radix Underwriting.